# Trading Comps and Comparable Transactions in the S&P Global IB/M&A Tear Sheet

The Investment Banking / M&A profile in the tear-sheet skill of S&P Global's plugin (GitHub repository anthropics/financial-services) describes a company as a possible target, acquirer or pitchbook inclusion. In a default 1-2 pages, it frames valuation in transaction multiples rather than an investment thesis. Two kinds of comparison appear in it: trading comps, which are peer companies, and comparable or precedent transactions, which are deals.

| | Trading comps | Comparable transactions |
|---|---|---|
| Starting point | Companies the user names, each queried | The specific industry found in the profile query |
| Fallback or limit | With no user list, the competitors tool finds 3-5 public peers | Included only where data permits |
| File in `/tmp/tear-sheet/` | `peer-comps.csv` | `ma-activity.csv` |
| How it is saved | Written immediately | Appended with `type=precedent` |

For peers found through the competitors tool, Claude is told to pull EV/Revenue (NTM), EV/EBITDA (NTM), revenue growth % and EBITDA margin %, where EV is enterprise value and NTM is next twelve months. The subject company's own multiples go in a separate file, `valuation.csv`.

Precedent searches depend on narrow wording. The skill's example prefers "cloud observability software M&A transactions" to "technology M&A". The `type=precedent` tag is needed because `ma-activity.csv` already holds the company's own acquisitions and divestitures.

The same directory collects results from the other queries, each written as soon as it returns: `company-profile.txt`, `financials.csv`, `segments.csv` (skipped when no segment data comes back) and `relationships.txt`.